Owner notifications in regulatory-legal, a plugin in Anthropic's claude-for-legal repository, cover gap assignments, due-date reminders and NPRM (notice of proposed rulemaking) alerts. They require a Slack MCP server in the user's environment. Without one, the gap tracker and the comment tracker still work, but the notifications won't post, and the skills flag ungated items in the status report instead.